# Worked Example: Companies, Employers and Patents Under the Anthropic Terraform CLA

This hypothetical case applies the Individual Contributor License Agreement (CLA) v2.2 of the Anthropic Terraform project, owned and managed by Anthropic, PBC.

**Who is the Contributor?** Suppose Company A makes a contribution and Company B owns 50% of A's outstanding shares. The agreement's "You" is the copyright owner, or a legal entity the owner has authorized, and a contributing entity counts as one Contributor with all entities that control it, are controlled by it or share common control with it. Ownership of 50% or more of outstanding shares is control, so A and B are a single Contributor. Beneficial ownership of A would also qualify, as would direct or indirect power to cause A's direction or management, by contract or otherwise.

**What if an employee contributes?** Under section 4, contributors represent that they are legally entitled to grant the license. If A has rights to intellectual property that includes the employee's contribution, the employee represents having permission to contribute on A's behalf, A's waiver of those rights, or a separate Corporate CLA executed by A with Anthropic, PBC.

**Which patents are licensed?** Section 3 covers only claims licensable by the contributor that are necessarily infringed by the contribution alone or combined with the Work (the Anthropic product it was submitted to). Anthropic and recipients of its software get a perpetual, worldwide, non-exclusive, no-charge, royalty-free license, irrevocable except as section 3 states, to make, have made, use, offer to sell, sell, import and otherwise transfer the Work.

**What if Company C sues?** Should C institute patent litigation, even as a cross-claim or counterclaim, alleging that the contribution or Work constitutes direct or contributory infringement, C's patent licenses under the agreement for that contribution or Work terminate on the filing date.